New Look is a redesign of two parts of the Claude Code extension for VS Code: the chat panel and the sessions list. Anthropic's changelog announced on December 7, 2026 that New Look was available, meaning that users could switch the extension over to the redesigned interface from that point.